**Q: I'd rather get still images than a video codec from Zoom RTMS. I assume I can switch to JPG and keep the 25 frames per second from the example?**

No, JPG cannot run at 25 fps. In the `@zoom/rtms` SDK, the `fps` field of `setVideoParams` ranges from 1 to 30 overall, but the ceiling depends on the codec. According to the RTMS SDK quickstart in the partner-built Zoom plugin, JPG (`codec: 5`) and PNG (`codec: 6`) are limited to a maximum of 5 fps, while H.264 (`codec: 7`) allows up to 30 fps. The quickstart's example can use `fps: 25` because it selects H.264. If you change the codec to JPG or PNG, lower `fps` to 5 or less. If you need more than 5 frames per second, stay with H.264.